Anthropic's webinar "Claude for Legal teams" includes a hands-on demo of Claude Cowork. In the demo, Cowork works through real legal documents, and four tasks are covered: redlining, extraction, comparison and drafting. The webinar is available on demand, and the demo is listed first among the things that Anthropic says viewers will learn from it.